**Controlling loading for one tool of your MCP server**

Claude Code defers MCP tool definitions by default and loads them when Claude needs them. If you build a server, such as a ticket tracker integration, you may want a single tool like `search_tickets` in context from the start. Users have a server-wide switch, `alwaysLoad`, in their configuration, and their choice can override yours. Your per-tool control lives in the tool's `tools/list` entry, inside its `_meta` object, under the key `"anthropic/alwaysLoad"`:

```json
{
  "name": "search_tickets",
  "description": "Searches the ticket tracker by keyword",
  "_meta": { "anthropic/alwaysLoad": true }
}
```